One break is the correct count for a ten-turn Claude API conversation whose history was edited once, at turn 3. On a model with preserved thinking, such as Claude Mythos 5.2, replayed thinking blocks must match the conversation that produced them, and in `drop_block` mode the API drops those that do not. That single edit puts dropped-block entries in `input_transformations` on eight responses, because the invalidated reasoning is replayed and rejected again on each later request. The eight responses all repeat the same break.